**Why are URLs null in my generated Terraform configuration?**

*I imported some agents and vault credentials using the Anthropic Terraform provider. I expected passwords to be left out, but the URLs came back as `null` too, and I never thought of a URL as secret. Did the import break?*

The import is working as designed. In the Anthropic Terraform provider these URLs are sensitive values, so the configuration produced by `terraform plan -generate-config-out=generated.tf` sets them to `null`.

Fill them in by hand in `generated.tf`. For agents, the URLs go in each agent's `mcp_servers`. For vault credentials, there are two arguments to check: `mcp_server_url` and `token_endpoint`. Once they're entered, run `terraform plan` to verify the result and `terraform apply` to complete the import.